**Q: Streamline Icons plugin: icons only, right? And what file formats?**

Despite the name, it covers more than icons. The Streamline Icons plugin, made by Streamline and listed in the Claude marketplace on claude.com, inserts four kinds of assets from Streamline: icons, illustrations, elements and emojis. The two formats its listing names are PNG and SVG. The listing's description opens with the words "Insert PNG and SVG icons, illustrations, elements and emojis from Streamline". A user who needs an illustration or an emoji, rather than an icon, is therefore still within what the plugin is described as inserting.